Scoring a sales territory of 4,000 accounts, work that once cost cross-functional teams hundreds of hours, runs overnight for one sales leader at Anthropic. The same tool helps him put together briefs on customers and pull forecasts each week. The tool is Claude Cowork, and the person who described this use is Travis Bryant, Anthropic's Head of US Mid-Market GTM (go-to-market).